Adding a property to a JSON schema alters its structure, and on Claude Fable 5.1 that discards the benefit of the grammar that the Claude API had compiled and cached for it. Removing a tool has the same effect when the request combines structured outputs with tool use, even if the schema itself is unchanged. Both cases are cache invalidation, and they work this way on Claude Mythos Preview and on every model with a version number of 5.5 or lower.